Lesson 2 of Anthropic's article "Building effective human-agent teams" is that every human and agent gets a defined role with the right tools for the job. A human-agent team shares one roster, one set of artifacts and one working space. Agents have their own credentials, skills and tool access, and different agents hold different roles. One might own a project's data analysis, another hold and enforce the design standard, and a third run research synthesis.